**Every member `tool_use` needs a `tool_result`**

A member `tool_use` block is Claude's call to one tool in the browser use toolset (`browser_toolset_20260801`), such as `type` or `key`. The Claude API requires a matching `tool_result` for each such call from an earlier turn. The requirement includes calls your application didn't run because a previous action failed. One unanswered member call is enough for the request to fail with an `invalid_request_error`.